Noor's trip-planning agent hands pieces of work to helper agents, and she wants her interface to add a row the moment a helper starts. She has been inferring this from phrases in the main agent's messages, which misses many cases.

In the Managed Agents beta of the Claude API, each helper runs in a child thread, and creating one emits `session.thread_created`. The event is written to the parent thread's output stream, so a client observing the session sees it. List Events can filter for it:

```
GET /v1/sessions/{session_id}/events?types[]=session.thread_created
```

Its `agent_name` is the callable agent the thread runs, which makes a good row label. `session_thread_id` is the public `sthr_` ID of the new thread. `workflow_run_id` identifies the workflow run that created the thread and is `null` for any other thread, so Noor can group rows by run when it is set.